An access report at a ferry-timetable app lists a Cloud KMS key with a grant to the project's Cloud Storage service agent, `service-123456789012@gs-project-accounts.iam.gserviceaccount.com`. No person owns that account, so an engineer assumes the grant is left over and prepares to revoke it.

The key encrypts the Google Cloud Storage bucket used for customer-owned storage, which is how Enterprise Frontier Safeguards (beta) on Claude Platform keeps a workspace's Sealed Safety Data in the customer's own cloud account. The service agent uses that key, and removing the key's grant to Cloud Storage would make the bucket's objects unreadable.

Disabling or destroying the key, or any of its versions, has the same result. Swapping in a different key is no way around this, because the bucket's default key must not be changed either. The engineer should leave the key, its versions and the grant untouched.